A team that already manages an Anthropic workspace as `anthropic_workspace` and wants the beta arguments has to move it to the other resource type of the public beta Anthropic Terraform provider. How it does so depends on the Terraform version. On versions earlier than 1.7, it runs `terraform state rm` against the old address and `terraform import` against the new address. Otherwise it adds two blocks: a `removed` block with `lifecycle { destroy = false }` for the old address, and an `import` block for the new `anthropic_beta_workspace` address.